**Q: Routes and port for the Zoom plugin's meeting dashboard sample?**

Port 3000, with three endpoints. The meeting dashboard example in the Zoom plugin for Claude (partner-built/zoom-plugin in anthropics/knowledge-work-plugins) is an Express server, and it prints its routes on startup:

```javascript
console.log('  GET  /api/meetings/:id        - Fetch & track meeting (zoom-rest-api)');
console.log('  GET  /api/meetings/:id/status - Get meeting status');
console.log('  POST /webhooks/zoom           - Webhook receiver (webhooks)');
```

`GET /api/meetings/:id` fetches a meeting from Zoom and starts tracking it, which is the zoom-rest-api skill's part. `GET /api/meetings/:id/status` reports the current state of a tracked meeting. `POST /webhooks/zoom` receives Zoom's event notifications and belongs to the webhooks skill.